To give an SDK MCP server a custom tool with type-checked inputs, a developer using the TypeScript Agent SDK needs a value of type `SdkMcpToolDefinition<Schema>`. That definition is built from the tool's name, a description of what it does, a schema for its input, a handler with the tool's logic and, optionally, some extras. The function that takes them, in that order, is `tool()`.

```typescript
tool(name, description, inputSchema, handler, extras?)
```